A developer at a small property-management firm spends most of the day in Claude Code. The firm's phone lines are answered by AI voice agents built on Synthflow, and she would like to work on those agents from the tool she already has open.

The Synthflow plugin, listed in the Claude plugin marketplace, is built for this. It connects Claude Code to the Synthflow AI voice-agent platform, and the link runs through an MCP server that Synthflow hosts. Once connected, Claude can create and configure voice assistants, manage phone numbers, calls, knowledge bases and actions, and run agent simulations. A first request might be the listing's own example: "Audit my workspace: which assistants have no phone number assigned, and which numbers are unused?"